**Choosing the permission mode for new conversations in VS Code**

Developers who want fresh Claude Code conversations in VS Code to begin in a particular permission mode have four choices: `plan`, `acceptEdits`, `bypassPermissions`, or `default`. Writing `manual` means the same as `default`, and both give **Manual** mode. Before `bypassPermissions` can be used, `claudeCode.allowDangerouslySkipPermissions` has to be enabled, which belongs only in a sandbox without internet access. The chosen value goes in `claudeCode.initialPermissionMode`, which ships without a default. On extension v2.1.225 or later it belongs in user settings rather than workspace settings.